The Common Room plugin's `Me` context guide tells Claude to filter account research, prospecting and briefing results to the user's own segments unless the user asks for a broader view. Those segments come from `Me`, the object for the currently authenticated user, and match the "My Segments" tab in Common Room. By default, "Show me accounts showing buying signals" is scoped to My Segments. The override example, "Show me all accounts in the workspace showing buying signals", removes the segment scope.